**Why the two `status` fields cannot be tested for equality**

Activity Feed attestation activities and Security posture endpoint results use different vocabularies, so the Compliance API daily check asks whether the values pair. An activity marked `accepted_risk` pairs with either of two response values, `failed_check_accepted_risk` or `attested_accepted_risk`. One marked `completed` pairs only with `attested_completed`. One marked `control_failed` has no partner at all. These pairings hold while the attestation remains in effect.